**Our prompts cap the answer length because the UI card is small. With a cap like that, does effort change anything at all?**

It can, mostly in the thinking. Effort sets how many tokens Claude spends on a response, and when the prompt fixes the length of the reply, the difference between levels can land in thinking instead of visible text.

Anthropic's sweep on Claude Opus 5.5 shows this. The prompt asked for a recommendation in under 200 words, and the visible reply stayed at about 400–480 tokens at `low`, `medium`, `high`, `xhigh` and `max` alike. Thinking went from 14–16 tokens at `low` to 2,958–6,427 at `max`. To see the effect on your card prompts, log `response.usage.output_tokens_details.thinking_tokens` at each level. Counts depend on the prompt and the model.